**Stages from first request to release**

The stages below arrange advice from Anthropic's December 14, 2026 article "Don't let infrastructure slow down your agent build" in working order.

**Stage 1: Request dependencies.** Expert knowledge, production data and access to internal systems often sit with other teams. Anthropic says asking early accelerates development, because the organizational delays otherwise stack up and add months before an agent reaches production.

**Stage 2: Fix the test case format.** The team agrees on a schema with its experts while collecting data, since one improvised for the first five test cases often needs redoing. Experts get an approved channel for submissions in that format. Historical-data tests and handwritten cases must form one coherent test set.

**Stage 3: Run trials.** Closed cases from a frozen copy of real data enter the schema beside the expert-written ones. The evaluation harness, which runs every task through the agent, grades the results and reports a score, takes the test cases and an agent config and starts trials in the runtime. Tool calls travel through the MCP gateway to the frozen copy.

**Stage 4: Review and repeat.** The observability platform stores the transcripts, and experts review them there. Their new test cases and rule fixes feed the following run.

**Stage 5: Score in shadow mode.** The harness can also score the agent while it runs alongside the human process without making real decisions.

**Stage 6: Gate the release.** The harness can gate each release. An agent release CI/CD pipeline runs newly tagged versions against regression eval sets before release and promotes only those that pass the thresholds the team is comfortable with.